**Q: I'm new to this and building a local MCP server that reads files. Right now I've typed my project folder straight into the code, which feels wrong. Is there a better way to learn which folders I'm allowed to use?**

There is: MCP roots. Instead of hardcoding a root directory, the server asks the host which directories the user approved. The server-capabilities reference of the `build-mcp-server` skill, in Anthropic's `mcp-server-dev` plugin, calls roots particularly relevant for MCPB local servers, which are local stdio servers packaged with their runtime, and points to `build-mcpb/references/local-security.md`.

Roots depend on the client supporting `roots: {}`, so check the client's capabilities first. When that support is absent, the fallback is a config environment variable.